A birdwatching journal app has a long field-guide system prompt and a dozen lookup tools. On one request, cache reads fall to roughly the size of those two parts, even though the developer's code sent the conversation as usual.

That pattern fits a dropped thinking block. The Claude API keeps three prompt cache tiers: tools, system and messages. When the API drops a thinking block (a piece of Claude's earlier reasoning) on a request, only the messages tier is affected, and it changes from that block's position onward. The tools cache and the system cache survive.

Two example causes are worth checking. One is replaying the block to a model that can't read it. The other is a history-editing-check `drop_block`. No cache-preserving alternative exists for a drop. Blocks that the receiving model can read, passed back unchanged, keep the cache intact.